Overnight, a translation agency's script sends hundreds of product descriptions to Claude. Luis, who inherited it, finds a hand-written loop that catches failures and sleeps for longer after each one. A comment dates the loop to October 2023, when the script used version 0.5.0 of the Anthropic Python SDK.

That loop imitates something the SDK's client took on shortly afterward. Version 0.6.0 of the Anthropic Python SDK, released on 2023-11-08, adjusted the client's retry behavior to exponential backoff. With exponential backoff, the wait between attempts multiplies after each failure, so repeated retries are spaced further and further apart. Luis can upgrade to at least 0.6.0 and let the client space out its own retries. If he wants to see how many retries a request took, version 0.33.0 (2024-08-09) added `retries_taken` to the raw response class.